**Before I click through Create workspace for EFS, what will it ask for, and does any answer get reported to Anthropic?**

In the Claude Console, **Create workspace** is on the Workspaces page. For an Enterprise Frontier Safeguards (EFS) workspace, select **Enterprise Frontier Safeguards**, choose your bucket for both storage settings, and choose your key if you use one.

The page may also ask a question about your end users. Answer it with the test for promptable and non-promptable offerings. A **No** leads to one more step: you either pick a user profile for your whole application or let setup create one, which sends Anthropic your answer. Work through that test beforehand so the answer is settled when the question appears.